**Choosing a Claude feature for state and context in long-running agents**

An agent built on the Claude API can run into three different problems that all look like "too much or too little context". Each has its own feature.

*The agent must remember something in a later conversation.* Use the memory tool, which lets Claude store information and consult it across conversations. It arrived as a beta on September 29, 2025, and since February 17, 2026 it has needed no beta header.

*One conversation is filling up with old tool activity.* Use context editing, a set of strategies that manage conversation context automatically. It launched in beta on September 29, 2025, and its first strategy clears older tool results and tool calls as the conversation approaches token limits.

*Thinking blocks are what accumulates.* Context editing covers this case too. On October 28, 2025 it gained thinking block clearing, identified as `clear_thinking_20251015`, which manages thinking blocks automatically.

A related question concerns output length. A developer who wants the longest possible response does not have to calculate the input size first. The stop reason `model_context_window_exceeded`, also introduced on September 29, 2025, makes it possible to request the maximum possible tokens without that calculation. A stop reason is the value that tells the caller why generation ended.

The two tools differ in scope. Memory carries information from one conversation to another, while context editing removes material inside a single conversation. A research agent that makes many tool calls today and resumes the project next week has both needs: clearing for today's old tool results, and memory for the findings that it should consult later.